An online bookstore runs a catalog-tagging service on Claude Platform on AWS. The developer plans to use a further API capability, and the cloud administrator asks exactly which permissions to grant, since she does not want to hand out broad access on a guess.

On Claude Platform on AWS, each API capability requires specific IAM actions. IAM policies grant them, and a policy is written with action names (what is allowed) and resource ARNs (the identifiers of the resources it applies to). Because the requirement is per capability, the new capability needs its own check.

The developer lists the API capabilities that the tagging service uses and looks up each in the IAM actions reference for Claude Platform on AWS on platform.claude.com. That reference gives the action names, resource ARNs and policy examples, from which the administrator writes the policy.